# Worked Example: Drawing Your Own Video in Zoom Layers API Camera Mode

Camera mode of the Zoom Apps Layers API overlays graphics on the user's own camera feed. The code below follows the camera mode example in the partner-built Zoom plugin's `zoom-apps-sdk` skill (repository `anthropics/knowledge-work-plugins`). Four of its details depend on how camera mode differs from immersive mode, the Layers mode that controls the whole meeting view. Here `config` is the result of `zoomSdk.config()`, and `myUUID` holds the user's own participant UUID.

```javascript
const rtWidth = config.media?.renderTarget?.width || 1280;
const rtHeight = config.media?.renderTarget?.height || 720;

await zoomSdk.runRenderingContext({ view: 'camera' });

zoomSdk.addEventListener('onRenderedAppOpened', async () => {
  await zoomSdk.drawParticipant({
    participantUUID: myUUID,
    x: 0, y: 0,
    width: rtWidth, height: rtHeight,
    zIndex: 1,
    cameraModeMirroring: true
  });
});
```

**Reading the size.** Camera mode positions things in raw pixels of the `renderTarget`, which is the virtual camera frame (1280x720 by default). That is why the width and height come from `config.media`. Immersive mode measures in CSS pixels instead.

**Waiting before drawing.** The draw call sits inside an `onRenderedAppOpened` listener because camera mode runs in CEF, the Chromium Embedded Framework, and CEF needs time to initialize. The example warns that drawing too early fails silently. Immersive mode runs in a standard WebView.

**Choosing the participant.** The call passes `myUUID` because camera mode allows `drawParticipant` to draw only the user themselves. In immersive mode the same method accepts any participant.

**Mirroring.** Setting `cameraModeMirroring: true` mirrors the video for self-view. The option exists in camera mode from v5.13.5 onward and has no counterpart in immersive mode, where it is not applicable.